**Claude Console's part in an Admin API registration**

The Claude Console remains part of the process when you register a customer's Enterprise Frontier Safeguards (EFS) bucket on Claude Platform with the Admin API, because it provides what the customer runs. For Amazon S3, that is a setup file and its commands. For Google Cloud Storage, it is a Terraform file and two `terraform` commands, and those commands carry the customer's user profile ID.